`external_user_details` is an optional object in the body of the Claude API's `POST /v1/user_profiles` request. It holds details about the entity that the profile represents, as the platform states them. Its fields are `account_status`, `country`, `email_hash`, `entity_type`, `name_hash`, `onboarded_at` and `reference_id`, and each is optional. The legacy beta headers `user-profiles-2026-03-24` and `user-profiles-2026-08-18` do not accept the object. They take a top-level `external_id` instead, and `user-profiles-2026-08-18` also takes `external_user_onboarded_at`.

```json
{
  "external_user_details": {
    "country": "US",
    "entity_type": "individual"
  }
}
```